**A colleague told me Zoom's realtime streaming only gives you audio and video from a call. Is that really everything it carries? I was hoping to work with text too.**

Your colleague's list is incomplete. According to the RTMS quickstart in the Zoom plugin of Anthropic's knowledge-work-plugins repository, Zoom Realtime Media Streams (RTMS) has 5 data types: audio, video, transcript, chat and screen share. Text is covered by two of them, transcript and chat. The quickstart's `RTMSManager` sample, for instance, listens for transcript text like this:

```javascript
RTMSManager.on('transcript', ({ text, userName }) => {
  console.log(`${userName}: ${text}`);
});
```

The same sample registers handlers for `'audio'`, `'chat'` and `'sharescreen'`. For more on all five types, the quickstart points to the plugin's Media Types reference, `media-types.md`.